Consistent namespacing is a naming practice recommended for the Claude API tool search tool, which searches a catalog and loads matching tool definitions on demand. Each tool name begins with a prefix for its service or resource, such as `github_` for GitHub tools and `slack_` for Slack tools. One search can then match every tool in that group. The names themselves should also be clear and descriptive about what each tool does.